Claude Code's built-in guard stays present, in place and switched on at startup even if stored server-managed settings say otherwise, until the session's fetch from Anthropic confirms them. In the same window, a plugin that only the stored list enables is treated as belonging to the user rather than the organization, if the machine has an endpoint-managed source that lists or enables its own plugins. The guard restriction covers cached values of `enabledPlugins`, `appendPlugins` and `prependPlugins`.